A code reviewer at a grant discovery service is asked to approve a short host allowlist, adapted from Anthropic's example, as the agent's only guard on where it browses. She needs to explain what is missing.

The example URL policy for the browser toolset (beta, Python and TypeScript SDKs) isn't production grade. A production policy needs much more, in areas such as these:

- Links Claude clicks, forms it submits, redirects, and requests a page makes on its own. Only the driver, the code that operates the browser, sees them.
- Hostnames and URLs taken from page content, which an attacker can choose.
- Parsing each URL the way the browser does, instead of finding the hostname with a plain string split.
- URL schemes, which the SDK doesn't check. Refuse every one the driver isn't meant to open.
- Egress rules on the container, for what no URL check can see.